**Q: We're about to roll Claude Desktop out to our agency's devices for Claude for Government. Does it matter whether the app or the configuration profile goes first?**

Push the configuration profile first wherever you can. A fresh install of Claude Desktop connects to claude.ai, but a user whose device already has the profile lands directly on the Claude for Government sign-in screen at first launch, with no chance to sign in to claude.ai by mistake.

Timing matters for later changes too, because Claude Desktop reads managed configuration at launch. If you change the profile on a device where the app is already running, have the user fully quit it, including from the menu bar or system tray, and then reopen it.